# Pre-launch checklist for a live-pricing job on Claude Managed Agents

Run through these items before starting a session, from the TypeScript SDK's `client.beta` namespace, that must produce a report from prices read on the web.

1. **Both web tools are on.** The agent has `web_search` and `web_fetch` set to `enabled: true`, because the job depends on live data.
2. **The sites are listed.** If the environment's networking type is `limited`, those tools can reach only hosts in `allowed_hosts`. With nothing listed, they yield neither pages nor search results. Each listed host is open to the sandbox as well.
3. **Any move to `unrestricted` was the user's decision.** That mode is the alternative when the sites cannot be named ahead of time. It grants full egress to the entire sandbox, which goes beyond the two web tools. Offer it with that warning instead of selecting it for the user, and if it is accepted, keep secrets and sensitive files out of the sandbox.
4. **The rubric can be checked line by line.** A rubric is the list of criteria that the work is graded against, and Markdown bullets are enough. For a pricing report, require one `report.md` in `/mnt/session/outputs/`, a source URL behind each claim, a summary table with a row for every competitor, prices current on the run date with their origin given per row, and no leftover placeholders, TODOs or empty sections.
5. **The rubric is passed as a string.** It goes in `rubric.content` of a `user.define_outcome` event:

```typescript
// STARTER_RUBRIC is a string holding the criteria from item 4
await client.beta.sessions.events.send(session.id, {
  events: [
    {
      type: "user.define_outcome",
      description: "Write a competitor-pricing report as report.md",
      rubric: { type: "text", content: STARTER_RUBRIC },
      max_iterations: 5,
    },
  ],
});
```